`auto_pager()` handles pagination in the Anthropic Rust SDK, which is in beta. The SDK's list methods for the Claude API return a single page per call. Chaining `auto_pager()` onto a list call lets you read all the items one by one with `try_next()`, while the SDK requests further pages whenever they are needed. This loop prints the ID of every model:

```rust
let mut models = client.models().list(ModelListParams::new()).auto_pager();
while let Some(model) = models.try_next().await? {
    println!("{}", model.id);
}
```